Sellers on a vintage-record marketplace upload sleeve photos and short audio samples. The founder crops pictures, trims clips and retypes track lists by hand every evening, and wants an agent to take over.

Claude Managed Agents (beta) cloud sandboxes ship with a tool for each chore. `ffmpeg` processes audio and video, which suits the samples. ImageMagick handles image manipulation through `convert` and `identify`. `tesseract` performs optical character recognition (OCR), turning the printed track list in a photo into text. None of them needs installing in a `cloud` environment.

The OCR step has a catch for this business: `tesseract` comes with English language data. The founder should not count on the pre-installed data for Japanese or German pressings. Self-hosted sandboxes include these programs only if your worker provides them.